An environment's network access setting, in Claude Tag environments that Anthropic hosts, governs three kinds of traffic that a Bundle's domain entries (allow and block rules) neither allow nor block: pages Claude opens with its fetch tool, plain HTTP requests, and some package installs. A block entry on a host is therefore incomplete. To keep the fetch tool and plain HTTP requests from reaching that host, also use an environment that doesn't allow it. The Claude Tag API for domain entries is in beta and available to Claude Enterprise organizations only.